Before launch, the developer of a garden-planning app is nervous. Her agent removes old planting notes on its own, and she wants to see which ones would disappear from lasting storage before letting that happen. Her first idea is to snapshot the notes nightly and compare.

Self-hosted Claude Managed Agents (beta) offers a dry run instead. On `EnvironmentWorker`, the option `memory_sync_deletions` decides whether locally deleted files also leave the memory store. In Python she passes `memory_sync_deletions="log_only"` when constructing the worker. The Go value is `environments.MemorySyncDeletionsLogOnly`, and the TypeScript option is named `memorySyncDeletions`.

In this mode the worker performs the same checks as the default `"enabled"` mode, then merely logs what it would have deleted. Uploads and downloads proceed normally. Once the logged deletions look right, she can switch to `"enabled"`, which deletes a memory after a later sync confirms the file is still gone.